The stream-first pattern for Claude Managed Agents is three steps in the TypeScript SDK, using the beta sessions API. The client opens the session's event stream, sends a `user.message` event to start the agent, and then iterates over the stream it already holds.

```ts
const stream = await client.beta.sessions.events.stream(session.id)
await client.beta.sessions.events.send(session.id, {
  events: [{ type: 'user.message', content: [{ type: 'text', text: 'Hello' }] }],
})
for await (const event of stream) { /* ... */ }
```

Because `stream` exists before the message goes out, the agent's first events are not missed.